How can an environment keep `limited` networking while sessions start for agents whose Model Context Protocol (MCP) server hosts are not in `allowed_hosts`? Without a change, Claude Managed Agents (beta) fails such a session creation with a 400 error. The host check can be turned off from the environment's networking, after which the unlisted host stops triggering that error. The way to do it is to give the value `true` to `allow_mcp_servers`, which Java spells `allowMcpServers`, PHP `allowMCPServers`, C# `AllowMcpServers` and Go `AllowMCPServers`.